A drone-mapping software vendor wants its long flight-planning guides to continue after a cutoff. Its customers reach Claude through different clouds, one of them in AWS GovCloud, so the product manager asks where this is possible and on what terms.

Resumable Messages, which continue a paused assistant turn with a resumption token, are in beta on every supported platform:

- Claude API
- Amazon Bedrock, except AWS GovCloud
- Amazon Bedrock (bedrock-runtime), through InvokeModel only, not Converse, and not in AWS GovCloud
- Claude Platform on AWS
- Claude Models on Google Cloud, both Anthropic managed and Google managed
- Microsoft Foundry

The customer using Amazon Bedrock in AWS GovCloud cannot use the feature there. As a beta, it is provided under the customer's agreement with Anthropic, such as the Commercial Terms of Service, and the Beta Services section of the Service Specific Terms.